The event **Program status updated** (`user_profile.program_status_updated` in the API) is an organization webhook, available only on Claude Platform, that says a customer's Enterprise Frontier Safeguards (EFS) status might have changed. A handler reads `data.user_profile_id`, retrieves that user profile, and acts on the profile's `programs.efs` (C#, Go: `Programs.Efs`). The status it finds there can be newer than the event. If the retrieval returns a 404 error, the user profile was deleted.